**I keep handing Claude jobs in the browser, and I'm curious what linking 1Password would actually change. What problem is it meant to fix?**

It addresses tasks that stall at a login screen. A browser task is a job that Claude carries out on websites for you, and some of those jobs can't be finished without signing in. With the 1Password integration for Claude, which Anthropic announced in beta for Mac on July 16, 2026, Claude can sign in with your 1Password logins during the task. You approve the login that Claude requests, and the work continues past the sign-in page.